Once a result exists for a tool call, the TypeScript reference custom tool loop for Claude Managed Agents (beta) sets the call's state to `"closed"` and takes no further step on it. Finding the right call requires a per-type lookup, because no single ID field is shared by the three result events. An MCP result (`agent.mcp_tool_result`) points back through `mcp_tool_use_id`. A built-in tool's result (`agent.tool_result`) uses `tool_use_id`. The client's own result for a custom tool (`user.custom_tool_result`) carries `custom_tool_use_id`.